A volunteer who runs communications for a community theater types, "Write our weekly status note," without saying which group it is for. Her chat, shared drive, email and calendar are not connected to Claude.

The 3P updates guide ("Progress, Plans, Problems") in the internal-comms skill of Anthropic's anthropics/skills repository covers this case. It tells Claude to make sure it knows the team name before writing, and to ask the user explicitly if the name is not specified. When Claude lacks access to sources such as Slack, Google Drive, email or calendar, it can ask the user for the things they want to cover. The user might also include those items directly, and then the task is mostly formatting them into the 3P format. If the volunteer names her team and pastes in her notes, the remaining work is largely layout.